**Uninstall or leave the release? Choosing after a Helm failure**

Removing the release is the wrong response when an upgrade of a Claude Enterprise MCP tunnel fails on Helm: keep it installed and repeat the identical `helm upgrade`. Among the Helm cases for running setup again, just one involves an uninstall. It applies when the very first install failed, which `helm history mcp-tunnel -n mcp-tunnel` confirms by listing a failed revision 1 and nothing else. Then `helm uninstall mcp-tunnel -n mcp-tunnel` comes first, followed by a new install of the chart.